**Why progress updates depend on timing in an async tool loop**

An async tool call on the Claude Messages API can have several `tool_result` blocks: a first one with `status: "running"`, sent right away, and later ones. A progress update is a later result that carries new output while the work goes on. The sample Python loop based on the tutorial "Build an async tool loop" sends none, and adding them touches this state:

```python
last_results: dict[str, ToolResultBlockParam] = {}  # by tool_use id: the results in the last message while no response from Claude follows it
running: dict[str, futures.Future[str]] = {}  # by tool_use id: the calls whose final result isn't in messages
```

Two functions need changes. The first is `take_finished`, which waits for results and collects them. It reacts only to calls that finish, so it must also handle and collect new output from calls that are still running. The second is `add_results`, which writes results into `messages`. It has to distinguish a call's first running result from a progress update, and `status` can't help, since the value is identical in both. The application needs another way to tell them apart.

A loop may choose to skip an update. It then keeps the update's output and sends no request.

The moment of that choice matters. During a hold, the loop leaves Claude's call to the `wait` tool unanswered, and the response containing that call isn't stored yet. `last_results` therefore still has the results that came before the response. A skip decision made at that point would read outdated state, so the decision belongs after `add_response`, the function that stores the response.